A managing partner has twenty AI ideas from eight companies and needs them in one order. Two near the top look equally strong, though one company will be sold within about a year.

Anthropic's `ai-readiness` skill, in the private-equity plugin of the anthropics/financial-services repository, stacks every leverage point from every company into one list ranked on three criteria. Dollar impact is the annualized contribution to EBITDA (earnings before interest, taxes, depreciation and amortization): cost out plus revenue lift, net of tool cost. Speed to value is the months to a first measurable result. Probability discounts for data quality, change management risk and management team capability. The tiebreaker favors opportunities with less than 18 months of hold period remaining, since those need to move now or not at all. His company nearing a sale wins the tie.